**Finding a page versus reading it in Claude Code**

Locating a web page and reading it are two separate steps in Claude Code. The first step sends a query to Anthropic's web search backend and yields only titles and URLs, with no result page fetched. That step belongs to the WebSearch tool. Getting at the content behind one of those URLs takes a follow-up, and the tool Claude relies on for it is WebFetch.